**Troubleshooting: a tool runner ends with `stop_reason == "pause_turn"`**

*Applies to:* the Anthropic Python SDK's beta `client.beta.messages.tool_runner`, as used in the Claude Cookbook zoom-tool notebook (published November 22, 2025).

*Symptom:* The runner finishes and the last message has the stop reason `pause_turn`.

*Cause:* Normally the runner calls the tool each time Claude asks, returns the result (in the notebook, a magnified crop from a `zoom` tool), and stops once Claude answers or `max_iterations` is used up. A pause is a separate case: the Claude API can pause a very long turn on the server. At the notebook's publication, the runner did not yet resume such turns itself.

*Fix:* Put the runner inside an outer loop that replays the transcript and continues. Bound that loop, just as `max_iterations` protects the inner tool loop from running away. The notebook allows five passes:

```python
for _reentry in range(5):
    runner = client.beta.messages.tool_runner(
        model=model,
        max_tokens=8192,
        tools=[zoom],
        messages=messages,
        max_iterations=20,
    )
    for message in runner:
        called = [block for block in message.content if block.type == "tool_use"]
        for block in called:
            print(f"[Tool] {block.name}({block.input})")
    final = runner.until_done()
    if final.stop_reason != "pause_turn":
        break
    snapshot = {}
    runner.set_messages_params(lambda params, _out=snapshot: (_out.update(params), params)[1])
    messages = [*snapshot["messages"], {"role": "assistant", "content": final.content}]
```

Each pass builds a fresh runner with `max_tokens=8192` and `max_iterations=20`, then iterates over its messages. Tool calls are the content blocks of type `"tool_use"`, and each carries a `name` and an `input`. After iteration, `runner.until_done()` gives the final message, and any stop reason other than `pause_turn` ends the outer loop. Otherwise the last three lines copy the transcript so far, append the paused assistant content, and pass the result to the next runner.